**Study notes: what enters a message in Claude Code 2.1.300**

What a person sees while composing a message and what Claude receives are separate things. Four entries in the Claude Code 2.1.300 changelog bear on that difference.

*Shown but not sent.* Mods, which extend Claude Code with hooks and interface elements, can decorate the prompt box. The new `virtualText` decoration draws text there that stays out of both the draft and the submitted prompt. A related display addition is the `dir` prop on a mod's `Text`, meant for right-to-left text: its rows read in that direction and sit flush right on Windows and in VS Code's terminal.

*Changed but not typed.* The contents of the prompt box can change without a typed edit. The `prompt.change` mod hook is raised in that case, and four causes are listed:

- a history entry is recalled
- the box is cleared
- an undo is applied
- a plugin fills the box

*Selected but not attached.* In VS Code, text selected in the editor can be added to a user's messages. The `claudeCode.attachSelection` setting was added so that a user can stop this from happening.

*Spoken, then read as text.* On the Claude Tag side, Claude in Slack gained support for Slack voice clips. What Claude reads is Slack's transcript of the clip, when Slack has one.